To emphasize a word, use bold and skip ALL CAPS. Keep exclamation marks rare and never use more than one, and leave ellipses out of most professional writing. Emoji can appear on social channels where they are appropriate, while professional channels should carry few or none. This guidance on punctuation and emphasis is part of style guide enforcement in the brand-review skill of Anthropic's Marketing plugin.